Tomás runs the booking software for a chain of climbing gyms. His parser crashes when it treats the arguments of an unfinished tool call as finished JSON, and he wants to know what he can rely on.

In the Claude beta Messages API, this block is a `BetaIncompleteToolUseBlock`. Its `partial_json` string holds the input so far, which can be empty and can be invalid JSON, so Tomás guards any parsing of it. The block also has `type: "incomplete_tool_use"`, a `name`, a `tool_use_id`, and `toolset_name`, which is a string or null. An optional `caller` says which party invoked the tool call: the model directly, or a server tool on its behalf.

```python
import json

if block["type"] == "incomplete_tool_use":
    try:
        args = json.loads(block["partial_json"])
    except json.JSONDecodeError:
        args = None  # empty or invalid JSON
```